**I'm scheduling a cost-cutting project that covers two Claude models, and I need to budget time for prompt edits. What number goes in the plan?**

Plan for at most about 3-4 prompt rounds per model, so roughly six to eight across your two. In an eval-driven cost-reduction search for a Claude app, the wins from prompt editing come in rounds 1-2, which is why the cap sits so low. You may finish sooner: prompt rounds also end once two consecutive variants fail to beat the incumbent (the current best configuration) by more than the noise band, the run-to-run variation of your eval. Treat the round counts as the expected shape of results, and re-measure on your own eval.